**Porting enrollment link code to Claude Platform on AWS: what changes?**

*Our code posts an `enroll_end_user` action to `/v1/user_profiles/{id}/action_urls`. Can I reuse it unchanged on AWS?*

Three things differ on Claude Platform on AWS: the path ends in `enrollment_url`, a beta header is needed, and the request has no body.

```
POST /v1/user_profiles/{id}/enrollment_url
anthropic-beta: user-profiles-2026-08-18
```

Remove the `action` object entirely. Code that reads the result can stay, because the response carries the same `url` and `expires_at` fields. `url` is the link your end customer opens to reach the Verification Portal and link their user profile to their Anthropic organization.